**`anthropic-beta: managed-agents-2026-04-01`**

The header `anthropic-beta: managed-agents-2026-04-01` accompanies calls to Send Events, the beta Claude Managed Agents endpoint at `POST /v1/sessions/{session_id}/events`. Anthropic's curl examples include it on three platforms: the Claude API, Claude Platform on AWS, and Google Cloud (Anthropic managed). Each of those examples pairs it with the same version header.

```bash
-H 'anthropic-version: 2026-10-21' \
-H 'anthropic-beta: managed-agents-2026-04-01'
```